Registering client-side middleware, working with fallback state, and passing the server-side `fallbacks` parameter are the three subjects a developer meets when adding refusal fallback to a Claude API application. Working code for all three exists in seven Anthropic SDK repositories: Python, TypeScript, Java, Go, Ruby, C# and PHP, with Rust the one exception. Look under `examples/` in the repository for the refusal-fallback / `fallbacks` examples.